One step in setting up Claude's scientific research tools can affect an entire Team or Enterprise organization. An Owner who selects **Set up** in **Organization settings > Claude Science** may be asked to turn on another setting, and that setting can go to everyone in the organization. It is called **Chat and Cowork unified**, and the Owner should find out who will receive it before turning it on for Claude Science, which is in beta.